**Can smarter breakpoint placement fix lost cache hits after follow-up messages? Claude Sonnet 4, thinking enabled, tool loop.**

Not if the breakpoints sit after the thinking. Claude Sonnet 4, on platforms that still serve it, strips earlier thinking blocks by default once you send a user message that isn't a tool result, and the prompt cache misses from the first removed block.

A thinking block can't have `cache_control` itself; it's cached as part of the content before a later breakpoint. A breakpoint on the `tool_result` or on the new user text therefore follows content that has just changed. The breakpoints stay in the request, but they don't prevent the miss. Keeping the blocks is what allows cache hits across a conversation, and thinking block clearing can change the model's default. Claude Haiku 4.5 strips thinking the same way.